The volunteer editor of a neighborhood newsletter handles files in two directions each month. He hands the finished issue to readers as a link, and he asks contributors for their photos. Since the newsletter lives in Dropbox and he works in Claude, he wants to know whether both chores are covered.

The Dropbox connector for Claude includes three tools for each. For shared links, which are the sharing links to Dropbox content, it has `create_shared_link`, `get_shared_link_metadata` and `list_shared_links`. For file requests, it has `create_file_request`, `get_file_request` and `list_file_requests`. Both groups follow the same naming pattern: one tool creates, one gets and one lists. The editor's link to the new issue would come from `create_shared_link`, and his call for photos from `create_file_request`. These six are part of the connector's 19 tools, and the connector respects his existing Dropbox permissions.